`commands` in a Claude Code plugin's `plugin.json` accepts three shapes: one path, an array of paths, or an object map. A path refers to a flat `.md` command file or to a directory. With the object map, each key is the command name that follows the plugin prefix. The manifest below defines a command that runs as `/deploy-tools:about`.

```json
{
  "name": "deploy-tools",
  "commands": {
    "about": { "content": "Explain what this plugin provides." }
  }
}
```